An expense-tracking app sends receipt photos to Claude and asks for merchant, total and spending category. The prompt has grown to a full page of pleading for clean JSON, yet totals still arrive as a number one time and a string the next, and some replies fail to parse.

This is a case for structured outputs on Claude Platform, which make Claude's response follow a schema. They suit extracting data from text or images, sorting content into categories, generating structured reports, and formatting API responses. They also fit when careful prompting still yields invalid JSON, missing fields, inconsistent types, or other schema violations. The receipt app touches several of these at once: image extraction, categorization and inconsistent types.

The developer writes a JSON schema for the three fields, sends it in `output_config.format` with `type: "json_schema"`, and reads the JSON from the response's text content block.